Microsoft Foundry supports thinking, the feature that lets Claude reason before answering, for all Claude models through the Messages API. Three other platforms have the same availability: Amazon Bedrock, Amazon Bedrock (bedrock-runtime), and Claude Models on Google Cloud (Google managed). On all four, the Messages API is the only API listed for thinking. Managed Agents is listed for thinking on a different group, made up of the Claude API, Claude Platform on AWS, and Claude Models on Google Cloud (Anthropic managed).